**Briefing: the Cloudflare plugin in the Claude marketplace**

The Claude plugin marketplace on claude.com carries a plugin named Cloudflare, listed at https://claude.com/marketplace/plugins/cloudflare. The listing gives its purpose in one sentence: "Build, test, and deploy applications on Cloudflare with platform guidance Skills and the Cloudflare MCP server."

That sentence names three activities and two means of carrying them out. The activities are building an application, testing it and deploying it, with Cloudflare as the platform in each case. The means are a set of Skills that give guidance on the platform, and the Cloudflare MCP server (MCP stands for Model Context Protocol).

According to the listing, the Skills are for the Cloudflare developer platform and cover six subjects:

1. Workers
2. Durable Objects
3. Agents SDK (SDK stands for software development kit)
4. MCP servers
5. Wrangler CLI (CLI stands for command-line interface)
6. Web performance

MCP appears in two roles in the listing. The Cloudflare MCP server, in the singular, is named alongside the Skills as something the plugin uses for work on Cloudflare applications. MCP servers, in the plural, are one of the six subjects on which the Skills offer guidance. The marketplace page also has a link labelled "View source" for the plugin's code.